**Q: My Claude API bill is climbing. Is there a sensible order for trying cost reductions, or do I just pick whatever looks biggest?**

Anthropic recommends this sequence of cost levers for Claude Platform:

1. Prompt caching
2. The 1-hour cache duration
3. Input trimming
4. Tool search
5. Data files through code execution
6. The Batch API
7. A prompt audit against the current model
8. A model upgrade
9. Lower effort
10. Re-running failures at higher effort
11. Asking for shorter answers
12. Raising `max_tokens`
13. An advisor (a second model the main one consults)
14. An orchestrator (one model delegating to subagents)
15. Fast mode

The last entries are not all savings: raising `max_tokens`, the advisor and fast mode showed no cost reduction.